Natural compaction points are the places in a workflow where history can sensibly be replaced by a summary, such as after each item is processed or each phase is completed. Identifying them is the first step that the November 24, 2025 Claude Cookbook tutorial recommends for implementing SDK-based context compaction. That feature is set with `compaction_control` in the Claude Agent Python SDK and summarizes the conversation when tokens exceed a threshold. Opus 4.6 users are advised to choose server-side compaction, which handles context management without SDK-level configuration.